**What goes inside one item of `container.skills`? Is the Skill's name by itself enough?**

Each item carries two fields: `type` and `skill_id`. Together they identify the Agent Skill (a package of instructions and optional resources) that Claude may use on that Claude API request.

The pattern doesn't change with the Skill's origin. A pre-built Skill from Anthropic is listed with its `type` and one of the IDs `pptx`, `xlsx`, `docx` or `pdf`. A custom Skill that you uploaded through the Skills API, the `/v1/skills` endpoints, is listed with its `type` and `skill_id` in just the same manner, so your code needs only one way of building these entries. Remember to include the code execution tool in the request, since Skills run in its container.